**Q: Before I connect Revnu to Claude, I want to confirm something: posts, ads and messages wait for my approval before going out, right?**

Right. According to the Revnu connector's listing in the Claude marketplace, anything to publish, post, launch or send goes to the user's review queue. The user approves each item themselves, and that approval happens in the Revnu app inside Claude. So when Revnu, an AI growth agent, prepares a blog post, a Google or Meta ad campaign or a follow-up to an existing customer, it lands in that queue first. Claude can use the connector to see what is waiting there for the user's review.